While the usual owner of a library-catalog assistant is on leave, a colleague needs higher permissions on that Claude project. The team's script should make the change and write a log line confirming who now holds which level.

A member's level inside a workspace (the project area) is the workspace role. The Admin API sets it through the `workspace_role` parameter, with values such as `workspace_developer` and `workspace_admin`. In the Python SDK, using an `org:admin` access token in `ANTHROPIC_AUTH_TOKEN` with `ANTHROPIC_API_KEY` unset:

```python
import anthropic

client = anthropic.Anthropic()

member = client.organization.workspaces.members.update(
    "user_01WxYzAbCdEfGhJkMnPqRsTu",
    workspace_id="wrkspc_01JwQvzr7rXLA5AGx3HKfFUJ",
    workspace_role="workspace_admin",
)
print(member.user_id, member.workspace_role)
```

Both `update` and `add` return an object with `user_id` and `workspace_role`, which supplies the log line. The object returned by `remove` has `user_id`, so a removal log can record that field.